**`system.message` sent with a result (Claude Managed Agents, beta)**

`system.message`, when it accompanies a call's result in a session with async tools, isn't guaranteed to follow the script's output in what the agent sees. It can take effect before the agent reads the output of the script. Word the system message so that it makes sense to an agent that hasn't yet seen what the script produced.